Reviewers need to know how much checking remains after a batch review, so the closing summary of Anthropic's corporate-legal tabular review counts, column by column, the cells marked `not_present`, `unclear` and `needs_review`. Those states mean, in order, that a clause is missing, that it cannot be classified with confidence, and that a person has to decide. Alongside the counts come the flagged columns, the file locations and a reminder that each cell is only a lead rather than a finding. This summary is the last step of the `tabular-review` skill.